**Enforcing one login method beyond the terminal in Claude Code**

Logins made through the VS Code extension, the SDK, `setup-token` or `install-github-app` were once outside the Enterprise control that forces a login method, since it covered just the terminal. Claude Code closed that gap on July 17, 2026, in version 2.1.212, by applying the control to all of those logins as well. The control in question is `forceLoginMethod`.